Ask what has to live on your infrastructure before picking how to host Claude Managed Agents. If the answer is only the execution of the agent's tools, self-hosted sandboxes cover it, and the service (API, agent loop, and storage) remains Anthropic's to run. If the answer includes the stored agents, sessions, and session history, sandboxes alone are not enough, since the service keeps that data. That storage requirement points to self-hosted Claude Managed Agents.